**The `pause_turn` stop reason**

`pause_turn` is a value that the Claude API might return in a response's `stop_reason` field when the request uses server tools such as web search. It marks the response as paused. To continue the conversation, make a subsequent Messages API request and pass the paused response back in it as-is, with no edits to its content.